**Q: Building a settings dropdown for effort. What values should I list for Claude Fable 5.2, which one gets preselected, and can I reuse the help text for other Claude models?**

List five values, from lowest to highest: `low`, `medium`, `high`, `xhigh`, and `max`. Preselect `high` if you want to match the default for Claude Fable 5.2 on the Claude API.

The order is safe to reuse, because effort levels rank the same way across Claude models. Be careful with help text that describes how much thinking a level produces, though. The amount of thinking at a given level can differ from one model to another, so `medium` on Claude Fable 5.2 may not match `medium` on Claude Fable 5.1.